To protect confidential inventions, one patent AI company relies on five measures: a guarantee of no model training, zero data retention agreements with sub-processors, encryption in transit and at rest, SOC 2 Type II certification and independent penetration testing. The company is Solve Intelligence, a Claude Platform customer. Anthropic's case study states that no security review of the company has ever ended in failure.